**Q: One of my MCP tools produces screenshots. I thought MCP tool results were text only in the Anthropic Python SDK. Can images come back?**

They can, in beta. Version 2.23.0 of the Anthropic Python SDK, released on 2026-12-18, added images in MCP (Model Context Protocol) tool results. To use them, send the `mcp-client-2026-11-21` beta header in place of earlier MCP beta headers.

The change affects your parsing code. In the beta types, the items of `mcp_tool_result` content became either text blocks or image blocks. A loop that assumes every item is text needs to check each item's type before handling it, and treat image blocks separately from text blocks.